**Q: Surely the old `files-api-2025-04-14` header is harmless to leave in? I figured the Claude Files API just ignores it now. We're on C# and about to start using file expiry.**

It still has an effect, and that effect touches expiry. Requests that send `files-api-2025-04-14` get a file's expiry value, `ExpiresAt` on `FileMetadata` in C#, back only when an expiry is set.

The way to work with expiry in the Anthropic C# SDK is to call `client.Files` with no beta header. There you set the lifetime at upload with `ExpiresInSeconds`, and `ExpiresAt` is `null` for a file with no expiry. The Files API is out of beta, so move your code off the header. That path needs SDK 12.41.0 or later.